To keep a bus-timetable site light on slow connections, its developer counts every font file. Before adding an AI login option, they want to know which typeface its label uses, and whether the label will turn purple or underlined like the site's visited links.

The label of a Claude button (Claude Platform OAuth, a prerelease Beta Service) is set in the system's sans-serif font at weight 500, 14 pixels by default. Its CSS holds the text color steady and removes decoration in every link state, while hover changes the background:

```css
.claude-button,
.claude-button:link,
.claude-button:visited,
.claude-button:hover,
.claude-button:focus,
.claude-button:active {
  color: var(--claude-button-text);
  text-decoration: none;
}
.claude-button:hover {
  background: var(--claude-button-fill-hover);
}
```

The hover fill is `#F5F4ED` on the light button and `#262624` on the dark one. A site rule such as `.nav a` can still override these styles unless it skips the `claude-button` class.